**Which settings control alert emails on a self-hosted Claude Managed Agents server? I need the env var names too.**

There are seven. Risk detection, the feature that emails you when a daily check finds new high-risk sessions or when it pauses an agent, relies on these settings:

| Setting | Environment variable |
| --- | --- |
| `mail.host` | `CMA_MAIL__HOST` |
| `mail.port` | `CMA_MAIL__PORT` |
| `mail.from` | `CMA_MAIL__FROM` |
| `mail.recipients` | `CMA_MAIL__RECIPIENTS` |
| `mail.username` | `CMA_MAIL__USERNAME` |
| `mail.password` | `CMA_MAIL__PASSWORD` |
| `console.url` | `CMA_CONSOLE__URL` |

Each variable name has a double underscore where the setting name has a dot. Six of the settings describe the SMTP connection and the addresses, while `console.url` supplies the link inside the alerts. On Docker Compose and Kubernetes, only the password is set through the environment.